**What makes tool use with Claude reliable**

Reliable, effective tool use depends on clear communication between Claude and the developer's code. At the moment Claude on Amazon Bedrock decides to use a tool, it has to know precisely which information the function needs and which format that information takes. An agreement between the two sides settles both points, working like a contract. The piece that plays this role is the tool's JSON schema.